The `bump-plugin-shas` action (anthropics/claude-plugins-community) treats release lookup failures for `releases-only` entries, those that follow GitHub releases rather than HEAD, in two ways. An HTTP 404, meaning no published release, holds the pin quietly and records the entry in the `skipped` output. Any other failure, such as a rate limit or transport error, causes a loud per-entry skip that names the HTTP status. A private or renamed upstream returns a masked 404, indistinguishable from having no releases, so it too is held quietly.